A finance manager at a trading firm accounts for holdings wallet by wallet, and one wallet holds several kinds of token that belong in different accounts. The tres-erp-rule-suggestions skill, from the TRES Finance plugin for Claude Code, covers this under by_wallet mode. There, inventory rules use `wallet` as the primary condition, optionally combined with `asset_class` for wallets that hold multiple asset types with different accounts.

Two patterns are given, a wallet plus asset rule and a catch-all per wallet:

```
wallet=0x... + asset_class=Ether → inventory_account=<ETH account>
wallet=0x... → inventory_account=<default for this wallet>
```

The first sends that wallet's Ether to its ETH account. The second points everything else in the wallet to the wallet's default inventory account. In the Tres Finance rule engine, rules with more conditions take precedence for the same account field.